**The `agent.thinking` event**

`agent.thinking` is an event in the Managed Agents session stream of the beta Claude API, with the object type `BetaManagedAgentsAgentThinkingEvent`. It indicates that the agent is making forward progress via extended thinking. The event is a progress signal and not a content carrier, and it has three fields:

- `type`: the value `"agent.thinking"`.
- `id`: a string that uniquely identifies the event.
- `processed_at`: a date-time string recording when the thinking was produced.